**Which revision of the agent was involved?**

Lucía looks after a customer-feedback agent for a hotel group, built on Claude Managed Agents. Tuesday's output looked odd, and two teammates disagree about whether that execution involved the older or the newer revision of the agent. So far they have been guessing from chat timestamps.

The Claude API's beta Get Deployment Run endpoint gives them something firmer. Calling `GET /v1/deployment_runs/{deployment_run_id}` with the header `anthropic-beta: managed-agents-2026-04-01` returns the deployment run, the record of a single deployment execution. Its `agent` field is an object with `id`, `type` and `version`:

```json
"agent": {
  "id": "agent_011CZkYqphY8vELVzwCUpqiQ",
  "type": "agent",
  "version": 1
}
```

Lucía fetches Tuesday's run, confirms the agent through `agent.id` and reads `agent.version`. The `type` inside this object is `"agent"`, which differs from the response's top-level `type` of `"deployment_run"`.